Deel is a plugin listed in the plugins section of the Claude marketplace, where it carries the tagline "Manage your global workforce, right in Claude." The plugin connects Claude to a user's Deel account. Once that connection exists, according to the listing, the user can take action across their entire global workforce from within Claude. The listing page offers an "Add to Claude" link.